**SEP-2243: the routing problem behind it**

SEP-2243, the Model Context Protocol (MCP) proposal on HTTP header standardization created on 2026-02-04, responded to a limitation of MCP implementations over HTTP at that time: all routing information sat inside the JSON-RPC payload. To extract something like a region or a tool name, a load balancer had to terminate TLS and parse the entire JSON body. Proxies and gateways had a related difficulty, because they could make no routing decision without deep packet inspection.